An IT administrator at a publishing house keeps an inventory of what each integration can call. The design team wants to manage its digital flipbooks from Claude, and he needs the exact list of operations for his records.

The Flipsnack connector for Claude has 12 tools:

```
collection_create
collection_delete
collection_get_collection
collection_get_embed
collection_get_list
collection_get_permissions
collection_get_reader_stats
collection_get_stats
collection_send_email
collection_set_permissions
collection_update
user_get_stats
```

Eleven names begin with `collection_`, after the flipbook collections in a Flipsnack account, and one, `user_get_stats`, begins with `user_`. He also notes that updating a collection, replacing its reader permissions and deleting it are marked as destructive, so Claude asks before running them. Every call goes through Flipsnack's own API and is limited to the account that signed in.